A finance student building practice peer tables for a set of banks and a set of online stores is puzzled that the same columns suit one group and not the other. The industry-specific guidance for Claude in the comps-analysis skill, from the market-researcher plugin of Anthropic's financial-services GitHub repository, treats the two separately.

Financial Services comps must have ROE (return on equity), ROA (return on assets), Efficiency Ratio and P/E. Net Interest Margin and Loan Loss Reserves are optional. Gross Margin and EBITDA are skipped because, in the skill's words, they are "not meaningful for banks".

Retail/E-commerce comps must have Revenue Growth, Gross Margin and Inventory Turnover. Same-Store Sales and Customer Acquisition Cost are optional, while heavy R&D or CapEx metrics are skipped.

Gross Margin, gross profit divided by revenue, is thus required on the student's retail table and left off the bank table.